**I inherited this `oidc-discovery-provider.conf`. What is each block for?**

```text
domains = ["oidc-discovery.prod.example.com"]

server_api {
    address = "unix:///run/spire/sockets/private/api.sock"
}

acme {
    email        = "platform@example.com"
    tos_accepted = true
}
```

It configures the SPIRE OIDC Discovery Provider, which serves the discovery document and JSON Web Key Set (JWKS) over HTTPS so Anthropic can validate workload tokens for Workload Identity Federation. `domains` names the serving host and must contain the hostname from SPIRE Server's `jwt_issuer`. `server_api` points at SPIRE Server's API socket, which the provider must be able to reach. `acme` uses the built-in ACME support to terminate TLS. The alternative to ACME is a load balancer in front of the provider that terminates TLS.